Built-in tools such as `bash`, `web_fetch` and `web_search` reach a Claude Managed Agents agent as members of one toolset, and each can be configured inside it. To give an agent that toolset, add one object to the `tools` array in the body of `POST /v1/agents`, under the `managed-agents-2026-04-01` beta header. The object is recognized by its type string, written exactly as `"type": "agent_toolset_20260401"`.